A beta user or assistant message built in PHP through `BetaMessageParam::with()` loses any `clearAt` or `outputConfig` value under Claude API version `2026-10-21`, because the factory discards both for those two roles. Only the system role carries them now. References to the old enum `BetaMessageParam\ClearAt` need the new name as well:

```php
use Anthropic\Beta\Messages\BetaSystemMessageParam\ClearAt;
```

The one PHP SDK class that holds the two properties and the enum is `BetaSystemMessageParam`.